Recorded tasks show what a proposed cutoff would cost a Claude API application. Comparing them against the cutoff gives two numbers: how many tasks it would have ended, and how many of those had correct answers. That count comes first when setting a call cap, a timeout, a task budget or any other limit, and the value chosen stays above the needs of healthy tasks. An eval check follows, because a hurried model can answer worse and a triggered stop loses the answer.